The value of `egress.gateway_listen` is a listen address, `:8410` by default, for the second listener of a self-hosted Claude Managed Agents server. That listener serves the egress gateway and nothing else. With the default address, it listens on every interface. The setting may be set only when `egress.gateway_enabled: true` is also in place; without that, the server doesn't start.